**Decision guide: how the example conditional deploy command chooses its path**

Conditional workflow branching is one of three multi-step patterns for Claude Code slash commands in advanced-workflows.md, a reference file of the command-development skill in the plugin-dev plugin (Anthropic's claude-plugins-official repository). The other two are the sequential workflow and the state-carrying workflow, and the file separately covers composition patterns such as command chaining and the pipeline pattern. In conditional branching, a command adapts based on conditions.

The example is a "Smart deployment workflow" command. It takes the environment as `$1`, its first positional argument, and gathers pre-flight information with inline Bash:

```markdown
---
description: Smart deployment workflow
argument-hint: [environment]
allowed-tools: Bash(git:*), Bash(npm:*), Read
---

# Deploy to $1

## Pre-flight Checks

Branch: !`git branch --show-current`
Status: !`git status --short`
```

Three conditions are then checked.

**Which git branch is current?**
- On main or master, the command requires approval.
- A feature branch draws a warning about the target.
- A hotfix branch goes through a fast-track process.

**Do the tests pass?** The command runs ``!`npm test` ``. If tests fail, its instruction is "STOP - fix tests first". If they pass, it continues.

**Which environment did the user pass as `$1`?**
- 'production' calls for extra validation.
- 'staging' follows the standard process.
- 'dev' needs only minimal checks.

From these results the command states which workflow it is proceeding with and lays out steps that depend on the environment and status. Its last line asks the user, "Ready to deploy? (yes/no)".